Compiling every query from scratch is work that Claude can avoid when metrics and joins are already defined in a semantic model it can reuse. This is the mechanism behind "Increase agent efficiency," one of the capabilities in a Claude Marketplace listing. The listing belongs to Omni Analytics, which says Claude reuses the definitions held in a customer's Omni semantic model.